Three invoices to a restaurant chain are long overdue, and the staff attorney at a linen-rental company wants a letter that asks plainly for the money. The company has no model letter on file.

With no seed doc (an example letter supplied by the team), the `/demand-draft` skill in the litigation-legal plugin of Anthropic's claude-for-legal repository uses its payment demand skeleton, in this order:

1. Parties and relationship context, in one paragraph.
2. Facts: the obligation and its source (contract section, invoice or order), with dates.
3. The default: what is owed, when it was due, and what happened or didn't.
4. Demand: a specific amount, a deadline and a method of payment.
5. Consequences: referral to counsel, interest, fees, collections, litigation.
6. A preservation notice, if relevant.
7. Signature block.

The skill says to deviate from this outline when the facts require it.